**`forceLoginOrgUUID`: adding Claude Console organizations**

`forceLoginOrgUUID`, a key in a Claude Desktop managed profile, takes a JSON array that lists your Claude organization's ID together with the ID of each Claude Console organization that you allow for Claude Console sign-in. A Console organization needs its own entry, because your Claude organization's ID doesn't cover it. Find the value in Claude Console under **Settings > Organization**, in the **Organization ID** field. The array has this form, with placeholders for the IDs:

```json
["<Claude organization ID>", "<Claude Console organization ID>"]
```